Where does the ID go, and where does the version go, when Java code updates an agent in Claude Managed Agents? They travel in separate places. The ID, which says which agent is meant, is the leading method argument of the beta call `client.beta().agents().update(...)`. The current version is set on a builder together with the field being changed. That builder comes from `AgentUpdateParams`, imported as `com.anthropic.models.beta.agents.AgentUpdateParams`.

```java
client.beta().agents().update(agent.id(), AgentUpdateParams.builder()
    .version(agent.version())
    .system("You are a helpful coding agent. Always write tests.")
    .build());
```